**Q: I want the report file Claude writes to link to its own Claude Code cloud session. Can I just append `CLAUDE_CODE_REMOTE_SESSION_ID` to `https://claude.ai/code/`?**

Not as is, because the prefix has to change. In a Claude Code cloud session, the value of the `CLAUDE_CODE_REMOTE_SESSION_ID` environment variable begins with `cse_`, and the transcript URL on claude.ai expects `session_`. To include the session link in something other than a commit or PR, such as a report file or a Slack message Claude posts, have Claude run this command and use its output:

```bash
echo "https://claude.ai/code/${CLAUDE_CODE_REMOTE_SESSION_ID/#cse_/session_}"
```

The substitution replaces the leading `cse_` with `session_`, and the command prints the complete transcript link.